Ingrid runs her coding conversations on Fable both at home and at the office. Comparing the two, she notices that the built-in helper to which Claude Code hands off exploration uses Opus at home and Fable at work, and she suspects a misconfiguration.

Nothing is wrong. That helper is Claude Code's built-in Explore subagent, and its model depends on the provider when the parent conversation runs Fable. Explore runs on Opus with a Claude subscription, an Anthropic Console account, or an LLM gateway reached through `ANTHROPIC_BASE_URL`. On other providers it runs on Fable. Ingrid's home setup is a claude.ai subscription, which explains Opus. Her employer uses Claude Platform on AWS (`CLAUDE_CODE_USE_ANTHROPIC_AWS`), which belongs to the other group even though it calls the Anthropic API, so Explore stays on Fable there.